A web app that embeds a Zoom meeting has to get its own interface out of the way once the meeting starts if it uses the full-page option, because that option occupies the whole page. The full-page option is called Client View, one of the web UI choices in the Zoom Meeting SDK. The advice to hide the host app's UI comes from `build-zoom-meeting-sdk-app`, a reference skill in the partner-built Zoom plugin for Claude, found in the GitHub repository `anthropics/knowledge-work-plugins`.